# The three tiers of KYC Screener compared

The KYC Screener (`kyc-screener`) managed-agent template, published in Anthropic's `anthropics/financial-services` GitHub repository, regards onboarding documents as untrusted and isolates its work in three tiers. They differ in document contact, tools and connectors.

| Tier | Touches untrusted documents? | Tools | Connectors |
|---|---|---|---|
| `doc-reader` | Yes | `Read`, `Grep` only | None |
| `rules-engine` / Orchestrator | No | `Read`, `Grep`, `Glob`, `Agent` | screening (read-only) |
| `escalator` (Write-holder) | No | `Read`, `Write`, `Edit` | None |

**Document contact.** Only `doc-reader` handles the untrusted onboarding documents. The other two tiers do not touch them.

**Tools.** `Read` is the one tool that all three tiers share. `Grep` belongs to both `doc-reader` and `rules-engine` / Orchestrator. `Glob` and `Agent` appear only in the `rules-engine` / Orchestrator tier. `Write` and `Edit` appear only in `escalator`, the tier that the template labels the Write-holder.

**Connectors.** The template lists a single connector, for screening. It is read-only and is assigned to `rules-engine` / Orchestrator. Neither `doc-reader` nor `escalator` has a connector.

**Outputs.** From `doc-reader` comes JSON that is length-capped and schema-validated. From `escalator` comes a spreadsheet at `./out/escalation-<packet>.xlsx`.

Taken together, the rows show that three things are held by three different tiers: contact with untrusted documents (`doc-reader`), access to the screening connector (`rules-engine` / Orchestrator), and the `Write` and `Edit` tools (`escalator`). No tier has more than one of them.